A chess-coaching site generates written commentary on members' games. Its founder judges the analysis too shallow and tells the developer, "Forget the current setup and use whatever Claude model is the most powerful." The developer considers building an ID by hand from a model's marketing name.

On the Claude API, that request resolves to Claude Fable 5.2, with the model ID `claude-fable-5-2`. The same ID answers a request for the "most capable model", for "fable", or for "fable 5.2". A guessed or constructed ID causes an API error when it is wrong, so the exact string matters. Claude Fable 5.2 is an active model with a 1M context window and 128K maximum output.

The Models API, which reports live capability data, confirms those limits over raw HTTP:

```bash
curl https://api.anthropic.com/v1/models/claude-fable-5-2 \
  -H "x-api-key: $ANTHROPIC_API_KEY" \
  -H "anthropic-version: 2026-10-21"
```